Claude might finish its answer, run out of the tokens a request allowed, emit a custom stop string, call a tool, exhaust a server-tool loop, decline, fill the context window, produce output that misses the schema, or be cut off at a server timeout. In that order, the Messages API labels these endings `end_turn`, `max_tokens`, `stop_sequence`, `tool_use`, `pause_turn`, `refusal`, `model_context_window_exceeded`, `schema_enforcement_failed` and `server_timeout` (beta). The label arrives in the `stop_reason` field of any successful response; requests that fail during processing are reported through errors instead.